# How to take inventory of customer-owned storage buckets with the Admin API

An organization that uses Enterprise Frontier Safeguards (EFS, beta) with several buckets can list them all through the Claude Admin API. Each bucket appears as an External Storage, which is Anthropic's record of the bucket.

**1. Request the list.** Results are ordered newest first, with 20 on each page. Passing `?limit=` raises the page size to as many as 1,000.

```
GET /v1/organizations/external_storage?limit=1000
```

**2. Follow the pages.** Take `next_page` from the response and send it as `?page=`.

```
GET /v1/organizations/external_storage?page=<next_page>
```

**3. Sort the records by `status.type`.** The names in the Claude Console, under **Storage destinations**, differ from the API values in two cases.

- `pending_configuration` (**Needs setup**): the bucket is registered and hasn't been activated.
- `available` (**Ready**): the bucket is activated and no workspace uses it.
- `active` (**Active**): at least one workspace is set to use it.
- `draining` (**Draining**): workspaces used it before and none does now.

Don't put `draining` entries on a cleanup list. Keep those buckets and keep Anthropic's access to them.

**4. Note the latest check.** For `available` and `active` records, `status.healthy` reports whether the bucket passed its most recent check. A value of `false` corresponds to **Failed last check** in the Console.

Label that column "passed latest check" in your inventory and avoid calling it "working". The value can remain `true` after a bucket has stopped working, so new objects under the bucket's `slab/` folder are what you should watch.